**Tool result size limit in claude.ai and Claude Desktop**

The maximum tool result size is the cap on how much one MCP tool call can return to Claude. For an MCP server that people use as a Claude connector in claude.ai or Claude Desktop, the cap is about 150,000 characters. The figure is approximate and is counted in characters. It applies to those two hosted surfaces; Claude Code has a separate limit, which is measured in tokens. Developers design each tool so that its output stays under this size.